**When a rule in the approval policy stops a pull request**

A rule in the repository's policy file, `.claude/approvals.yml`, can keep the **Claude Approvals** check from passing. Open the check's summary to see which rule it is, find out from the file's maintainer what would satisfy it, and push a commit with the fix. Two title forms point to this case: **Held by** with the rule's purpose quoted after it, and the generic **Held by a policy rule**.